**We keep our KMS keys in a security project, our buckets in a storage project, and call Claude from a third. Does only the calling project need verifying for EFS data controls?**

All three do. To set keys and buckets for Enterprise Frontier Safeguards (EFS, in beta) on Google Cloud through the beta data controls API, you must prove ownership of each project that sends requests or holds a key or a bucket.

Ownership is one of three requirements. You also need a Claude Console organization that isn't managed through a cloud provider, and Anthropic has to approve your setting of keys and buckets. The setup guide that your Anthropic account team provides has the full steps for meeting each requirement.